# A Conversation About Learning to Prompt Claude by Doing

**Priya:** Long reference pages don't stick with me. Can I learn prompt engineering for Claude by working through exercises?

**Tomás:** You can. Anthropic points interactive learners to two tutorials that work as an alternative starting point. One is on GitHub and is full of examples. The other is a lighter-weight version that runs as an interactive spreadsheet in Google Sheets.

**Priya:** I'll take the GitHub one. Where is it?

**Tomás:** At https://github.com/anthropics/prompt-eng-interactive-tutorial. It covers the fundamentals, with one caveat: it was written for Claude 3 models.

**Priya:** Our app is going to use one of the latest models. What do I do if the tutorial's advice differs from the current documentation?

**Tomás:** Follow Anthropic's "Prompting best practices" page wherever the two differ. That page is also where the tuning guidance specific to Claude's latest models is kept. The address is https://platform.claude.com/docs/en/build-with-claude/prompt-engineering/claude-prompting-best-practices.

**Priya:** Suppose I want the broader craft too, the part that isn't about Claude in particular.

**Tomás:** That has its own home. The blog post at https://claude.com/blog/best-practices-for-prompt-engineering deals with general prompt engineering, beyond the Claude-specific techniques in "Prompting best practices".

**Priya:** So I do the tutorial for fundamentals, check it against the best practices page, and read the blog post for the general skills.

**Tomás:** That order suits someone who learns by doing.